API documentation that made it "simple, clear and fast to get started" is what Hostinger's product lead pointed to when describing how the company added Anthropic's models to its AI-powered website and app builder. He said that bringing in Claude family models "was a breeze." The speaker, quoted in Anthropic's customer case study, was Dainius Kavoliunas, Head of Product for Hostinger Horizons.